**Q: Haiku or Sonnet for worker agents in a Claude Managed Agents team? Some of my tasks are plain extraction, others involve weighing what a source says.**

Both are suitable, for different workers. In a multiagent roster, meaning the agents a coordinator delegates to, the low-cost choice is Claude Haiku 5.5 (`claude-haiku-5-5`). Choose Claude Sonnet 5.6 when the worker needs more judgment.

For your case, plain searching, reading and extraction fit Claude Haiku 5.5, while the tasks that weigh a source are candidates for Claude Sonnet 5.6. The model is set on the worker's own agent definition, and its tokens are billed at that model's rates. Either way, give the worker a narrow `system` prompt and only the tools it needs. Multiagent sessions are part of the Managed Agents beta.